A veterinary clinic group gives its Claude Enterprise assistant access to an appointment system through an MCP tunnel. Its developer has a fresh credential running on two of three installs and wants the outdated one shut off today.

That credential is the tunnel's connect token, which the tunnel client in each install's tunnel stack reads at startup. Revoking it is a job for an Owner, meaning someone with the Owner or Primary Owner role, who works from the tunnel's page under **Organization settings > Tunnels** in claude.ai.

The request should wait, though. An install disconnects when its token is revoked, so the third install would drop offline. The developer switches that install first and asks the Owner to revoke the old token only once every install has stopped using it. A leaked token is handled differently, through the procedure for responding to a leaked credential.